**Our self-hosted runner is up to date. Does the Claude Code version on the CI machine that launches test sessions matter?**

Yes. The `--environment` and `--ref` dispatch flags require Claude Code v2.1.224 or later on the machine that runs the test script. That is the same minimum version as the self-hosted runner itself.

Those two flags start the test session: `--environment <environment-id>` creates it on your self-hosted environment, and the optional `--ref <branch>` bases its checkout on a named ref.

```bash
claude -p "<prompt>" --environment <environment-id> --ref <branch> --output-format json
```

Confirm the CLI your script calls is v2.1.224 or later before relying on them. Self-hosted environments are in public beta on Team and Enterprise plans.